A localization specialist copies a line of text out of Claude Code, pastes it into her translation file, and sees an odd code starting with `U+` in the middle of a word. She wonders where it came from.

Claude Code 2.1.353 changed how invisible characters are displayed: they now show as `U+` codes. Text copied from Claude Code includes those codes, which explains why one landed in her file. The change does not apply on third-party providers.

If she prefers the earlier behavior, she can switch it off with this setting:

```
CLAUDE_CODE_SHOW_HIDDEN_CHARACTERS=0
```